**Does the audit log show every Claude Tag deletion?**

*Someone deleted a Slack channel last week and I see nothing about it in our audit log. I thought all of these got logged.*

They don't all appear. Your organization's audit log, which you read through the Compliance API, records disconnecting a workspace or an Enterprise Grid and removing a channel's scope (its Claude Tag settings and access). Deletions that originate in Slack are absent, which covers your deleted channel and also uninstalling the app. Two more things go unrecorded there: a member selecting **Disconnect** in the **Home** tab, and sessions removed by the **Retention period for Claude Tag sessions** setting.